**Self-test: listing files with the Claude Files API**

The list endpoint of the Claude Files API returns the files you have uploaded. Work out each answer before reading it.

**1. A workspace holds 75 files, and a request sets no parameters. What comes back?**
The 20 most recent files come back. The default page size is 20, and files are ordered newest first.

**2. What is the largest page a single request can ask for?**
The `limit` parameter controls the page size, and its ceiling is 1,000 files.

**3. How does a client reach the files beyond the first page?**
Pagination is cursor-based. The response includes a `next_page` value, and the client sends that value back as the `page` parameter on the following request. In the Python SDK, `client.files.list()` returns the first page, and auto-pagination helpers handle the later ones.

**4. An application knows the IDs of 60 files and wants to check only those. Must it page through everything?**
It doesn't have to. One request can carry up to 100 file IDs as `ids[]` query parameters, so 60 IDs fit.

**5. May that request add `limit` to cap the result?**
It may not. Neither `limit` nor `page` can accompany `ids[]`. The response is always one page, with `next_page` equal to `null`.

**6. The response's `data` holds 58 entries, and no error was raised. What happened?**
Two IDs did not resolve to a file in the workspace, and the API omits such IDs from `data` silently. Comparing the 58 returned IDs against the 60 requested ones identifies the missing pair.